The `stream` object bound by `with client.messages.stream(...) as stream:` in the Anthropic Python SDK can be read in either of two ways. Its `text_stream` attribute gives the response text. Iterating the object itself gives typed events, which let code distinguish the kinds of content a Claude API response may hold: text, thinking blocks and tool use.

```python
# Option 1: response text
for text in stream.text_stream:
    print(text, end="", flush=True)

# Option 2: typed events
for event in stream:
    if event.type == "content_block_start":
        print(event.content_block.type)
```

Either loop goes inside the `with` block.